**Does Website Generator by B12 expose just one tool?**

It does, going by its Claude marketplace listing. Under its tools, the listing for Website Generator by B12 names a single entry:

```
generate_website
```

No separate tools are named there for design, code or copywriting, even though the listing says the plugin generates, designs, writes code and creates copy for a website. The plugin is powered by B12, and its listing says you begin by giving a project or business name plus a description of what to build, such as goals and structure.